A real estate app values homes by looking up comparable sales. To save round trips, the developer collects ten lookup requests from the agent and then answers them as a group. Some sessions stall with a few requests collected and the rest never arriving.

The batching is the likely cause. In a Claude Managed Agents session (beta, header `managed-agents-2026-04-01`) with async tools, where the agent keeps working while tool calls run, the server can hold back a call until the client answers others. A client that waits for more calls may be waiting on one that the server is holding.

Each call should be answered without waiting for more: start the lookup on its `agent.custom_tool_use` event if it is allowed, and send `user.custom_tool_result` when it completes. The client must also handle every custom tool that the agent has and every call that can need confirmation.